**What starts when the MCP Inspector runs with no mode flag**

A developer who wants to examine a Model Context Protocol (MCP) server through a graphical interface needs no special option. Running `npx @modelcontextprotocol/inspector` with no mode flag opens the default mode, a browser-based single-page app whose connections to MCP servers are held by a small Node server working behind it. This mode is called the web client, and no other surface of the MCP Inspector is as rich.